# Code review: a Claude Code plugin with one skill, an output style and a hook

**The change under review.** A plugin declares its skill with this entry:

```json
"skills": ["./"]
```

The skill's frontmatter reads:

```yaml
---
name: release-check
---
```

The author's README tells users to invoke the skill by the name of the plugin's directory, and to restart Claude Code after every plugin update.

**Comment 1: the invocation name in the README is wrong.** Claude Code 2.1.94 (April 7, 2026) changed how plugin skills declared with `"skills": ["./"]` are named. The invocation name came from the directory basename before; that release switched it to the frontmatter `name`, which stays stable across install methods. The README should use `release-check`.

**Comment 2: the restart step is unnecessary for skills.** Version 2.1.98 (April 9, 2026) improved `/reload-plugins` so that it picked up plugin-provided skills with no restart. Recommend that command.

**Comment 3: the output style may use `keep-coding-instructions`.** The author asked whether this frontmatter field is supported in an output style that a plugin ships. Support for it in plugin output styles was added in 2.1.94.

**Comment 4: the hook has a field for titles.** The setup notes describe a `UserPromptSubmit` hook meant to label each session. Version 2.1.94 added `hookSpecificOutput.sessionTitle` to that hook type for setting the session title, and the hook should use it.

**Comment 5: simplify the debugging notes.** They send users to `--debug` whenever the hook fails. With 2.1.98, hook errors in the transcript began to include the first line of stderr. Have the hook print its most useful message first, and tell users to read the transcript.